**Time available to mods at the end of a session**

For work at the end of a Claude Code session, mods have 1.5 seconds in total by default, not 1.5 seconds per hook. The clock begins only after the settings `SessionEnd` hooks have finished running. The length comes from the SessionEnd hook budget, so changing that budget changes what mods receive. The hooks that share this window are the ones mods register on the `session.end` event.